Priya runs operations at a logistics firm on a Claude Team plan. Her colleagues built an in-house plugin, and she wants it in the hands of the dispatchers, who work in claude.ai chat and Cowork, and also the six engineers, who work in Claude Code.

An organization on a Team or Enterprise plan has two ways to roll out a plugin it built, and they reach different people. Organization settings on claude.ai place the plugin on members' accounts, which is where chat and Cowork pick it up. That route covers the dispatchers. Claude Code managed settings have Claude Code install the plugin on developers' machines, which covers the engineers' terminals. Priya decides by audience: account-based users get it through organization settings, and developer machines get it through managed settings.